**We're building a multilingual document Q&A app that streams cited answers and also returns typed data. Would anything be missing if we go through Google Cloud?**

Everything you describe is supported on Claude Models on Google Cloud (Anthropic managed), the Claude API run by Anthropic and reached through your Google Cloud project. For inputs, it has vision (images), PDF support, the Files API, and search results. For outputs, it has citations, message streaming, and structured outputs with typed structured output helpers. Multilingual support is included, along with Agent Skills in both custom and pre-built forms. None of these is marked beta on the offering. Check the **Availability** section of each feature's page to confirm that your model supports it.